# Briefing: Failures When Creating Zoom Meetings

**Scope.** This briefing covers error handling in the Zoom plugin's meeting lifecycle example, part of the `rest-api` skill under `partner-built/zoom-plugin` in Anthropic's `knowledge-work-plugins` repository. The example's `createMeeting(accessToken, meetingData)` helper sends the create request to the Zoom REST API and throws an error that includes Zoom's message when the request fails. The handlers then match on the text of that message.

**The limit.** The example states that each user is allowed 100 meeting/webinar create/update operations per day. The count resets at 00:00 UTC.

**Responses by message.**

| Message includes | Interpretation in the example | Action |
|---|---|---|
| `Too many requests` | Per-user limit hit | Wait 5 seconds and retry |
| `Invalid field` | Validation error | Check `start_time` format, `type` value and similar |
| `User does not exist` | Invalid `userId` | Log it |
| Anything else | Not classified | Rethrow |

**The retry function.** The first row is handled by `createMeetingWithRetry`, which makes up to `maxRetries` attempts, 3 by default:

```javascript
async function createMeetingWithRetry(accessToken, meetingData, maxRetries = 3) {
  for (let attempt = 1; attempt <= maxRetries; attempt++) {
    try {
      return await createMeeting(accessToken, meetingData);
    } catch (error) {
      if (error.message.includes('Too many requests')) {
        console.log(`Hit per-user limit. Attempt ${attempt}/${maxRetries}`);
        if (attempt < maxRetries) {
          await sleep(5000);  // Wait 5 seconds
          continue;
        }
      }
      throw error;
    }
  }
}
```

With the default setting there are at most two calls to `sleep(5000)`, because no wait follows the final attempt, whose error is rethrown. Errors without `Too many requests` skip the retry and are rethrown immediately.

**The validation handler.** The example sorts `Invalid field` and `User does not exist` in a separate `try`/`catch` block around `createMeeting`, which logs those two cases without retrying and throws every other error onward.